Farah is building a recipe app and wants to try prompts from her terminal. Her team already issues a secret string per developer for calling Claude, and she would like to reuse that approach without going through a browser sign-in.

Anthropic's `ant` command-line tool accepts an API key as one of its credential sources. It looks for the key in an environment variable named `ANTHROPIC_API_KEY`, so Farah only has to place the value there. New keys come from the Claude Console, at https://platform.claude.com/keys/api-keys.

```bash
export ANTHROPIC_API_KEY=sk-ant-api03-...
ant models list
```

The key is an alternative to `ant auth login`, which runs a browser-based OAuth flow against the Claude Console. If Farah wants to check that the CLI chose her key, `ant auth status` prints the credential source it selected.